**Q: I'm the admin for our Claude org. Is there an API that tells me which plugins people actually install and use?**

Yes. The Claude API's beta organization analytics include a Get Plugin Usage endpoint, `GET /v1/organizations/analytics/plugins`. It reports install and invocation usage for each plugin in your organization and covers three surfaces: Claude Code, Cowork, and Chat and Cowork unified, which is Cowork's features inside claude.ai chat. Rows come back sorted by plugin name, and the results are paginated.

Your API key must have the `read:analytics` scope. A request for one day looks like this:

```
GET /v1/organizations/analytics/plugins?date=2026-03-02
```